**Budgeting tokens for an inherited conversation**

When estimating the input size of a conversation that started on Claude Fable 5 or Claude Opus 5 and continues on a newer model, include the old `thinking` blocks if that model reads them. Blocks that are read get passed along and add to the input-token count. This is the case for an upgrade to Claude Fable 5.1 on the Claude API, which reads both of those models and several other earlier ones, with no change needed in how the client handles its history.